Connor's release bot held a deploy call for approval, the reviewer declined, and his code left the loop. He now wants the conversation to carry on without the deploy. The bot uses the Anthropic Python SDK's tool runner with `stream=True` and `run_tools_eagerly=True`, where `runner.defer_tool_call()` holds a call. How he continues decides the call's fate.

Only a new runner on the same message thread gives the held call an error result instead of running it, so that is his route. `runner.until_done()` runs the call, and so does a runner given the beta `resumption` token.

One exception applies. If the reply stopped at `max_tokens` or `server_timeout`, `until_done()` only stops holding the call, and the next runner on the thread runs it. Connor should avoid `until_done()` after a refusal in that case as well.